Dalia manages the tooling for a small logistics company whose staff have started running AI agents on everyday work. Her manager asks whether anything exists that is aimed at keeping those agents safe, something built around spotting trouble and reacting to it, and whether it comes with any mark from Anthropic.

One candidate she can bring back is Gen Sage, a plugin in the Claude marketplace. Its listing describes it as "Safety for Agents" and says it provides Agent Detection & Response, abbreviated ADR, for AI agents. That description lines up with both halves of the request, detection and response. On the second question, the listing carries the "Anthropic verified" label.

To look it over, Dalia opens claude.com/marketplace/plugins/gen-sage. In her note to her manager she records the name, the label, and the listing's own wording: "Safety for Agents - Agent Detection & Response (ADR) for AI agents."